Zoom Cobrowse SDK setup gives a developer four credentials, which the Zoom plugin's get-started guide says to save securely. The SDK Key is public and appears in the CDN URL and in the `app_key` claim of a JSON Web Token (JWT). The SDK Secret is private and signs JWTs, on the server side only. The API Key and the API Secret are both private, and both serve REST API authentication, which is optional.